**Q: Need to send custom HTTP headers to a remote MCP server from the Inspector. How? More than one?**

Use `--header "Name: Value"`, which sets HTTP headers for an HTTP or SSE server in the MCP Inspector. The flag is repeatable, so add one occurrence for each header:

```bash
mcp-inspector --server-url https://api.example.com/mcp --transport http \
  --header "X-Team: qa" --header "X-Trace: on"
```

The web, CLI and TUI clients all define it, with one restriction. On the web client, `--header` requires an ad-hoc HTTP/SSE server, one named directly on the command line as above, and it is rejected next to a `--catalog` or `--config` file. The CLI and TUI apply it on top of a file's settings.